The crm-autopilot skill in Anthropic's Small Business plugin lets Claude suggest moving from the lightweight CRM to a real CRM such as HubSpot only when the data says so. It lists three signals: more than about 150 open deals, more than one person needing to edit at the same time, or the owner asking for reporting the sheet cannot do. The suggestion is made once and not repeated. The skill's reasoning is that an owner who decided against a CRM usually did so for a reason, and nagging turns a useful skill into an annoying one.